**What Claude's gift pyramid shows that a spreadsheet hides**

The gift pyramid that Claude draws inline in the Claude app, a tiered view of the donations a fundraising campaign needs, makes the prospect math visible at every tier. A spreadsheet pyramid tends to hide that math. For example, closing three gifts at the $100K level takes nine to twelve qualified prospects at that level, while most mid-size organizations have four or five. The difference between those figures is the real feasibility question for the campaign.